**Rising numbers with overlapping intervals**

Scores that inch upward over several rounds of tuning a Claude-powered app may not reflect real improvement. If the intervals around those point estimates keep overlapping, no round has cleared the noise. The `/claude-api hillclimb` workflow then pauses content changes and sorts the leftover failures by root cause, into buckets such as artifact gap, grader disagreement, and harness or infrastructure trouble. The condition that triggers this categorization is called a plateau.